A plugin kept on bitbucket.org can be listed in a marketplace that a Team or Enterprise organization syncs to claude.ai, provided its repository is public, because it is fetched with no credentials. The same goes for a github.com or gitlab.com source that doesn't qualify to be private. A source on a host outside the accepted rules is refused. Organization sync calls these credential-free repositories on the three hosts public plugin sources.